**Q: What happens if the backup model says no too?**

Your app gets the last refusal. With server-side fallback on the Claude Messages API (beta, `server-side-fallback-2026-07-01`), the sequence runs like this: your app sends a request containing the `fallbacks` field, the requested model declines, and the API passes the same request to the fallback model. If that model answers, its answer comes back to you. If it declines as well, the response carries the final refusal. Setting `fallbacks` therefore doesn't guarantee an answer, and your code still needs a branch for a response whose `stop_reason` is `refusal`.